**Are we stuck with the email domain we signed up with on Claude?**

*I was told a Claude Team or Enterprise organization is locked to one email domain forever. We now have staff on a second company domain. True?*

That's not accurate. The domain used to create a Claude Team or Enterprise organization starts as the allowed email domain for members, but additional domains can be added after the account is created.

Two conditions apply. The person adding the domain must be an Owner, and the organization must not be using domain capture. If both hold, an Owner can click "Add or edit domains" under Domains, enter the second domain, click "+", and then click "Save."